Getting Claude Sonnet 5.5 to skip its up-front thinking took two things at the model's launch on September 28, 2026. First, the request had to run at `high` effort or lower. Second, the thinking type had to change from the `"disabled"` value that Claude Sonnet 5 code might carry over. The value to send in its place was `between_tools`:

```json
{"thinking": {"type": "between_tools"}}
```